**List Plugin Versions endpoint**

List Plugin Versions is an endpoint of Anthropic's Plugins API, which is open to Claude Enterprise organizations only (not Claude Platform organizations, and not organizations with HIPAA readiness enabled). It returns the versions of one Plugin, ordered newest first. The method and path are:

```
GET /v1/organizations/plugins/{plugin_id}/versions
```

The `{plugin_id}` segment is replaced with the ID of the Plugin whose versions are wanted.